**Do bootstrap headers go anywhere besides the config fetch?**

*My understanding was that Claude Desktop sends `bootstrapHeaders` only when fetching config. We also host a plugin marketplace on the same server.*

They can reach that marketplace too. `bootstrapHeaders` holds static HTTP headers for bootstrap requests, and `bootstrapHeadersHelper` is the path to an executable that prints such headers as a JSON object; both have been available since Claude Desktop 1.32885.1. The app also sends the headers from both keys to a plugin marketplace when two conditions hold. The marketplace must be on the bootstrap server's own origin, and its entry in `allowedPluginMarketplaces` must set `credentialKind: "inferenceCredential"`. Check your marketplace's entry for that setting to see whether it receives the headers.